`usage` in a Claude API response is the place to read billed tokens, even when a stream also carries token estimates. The `estimated_tokens` values that the `thinking-token-count-2026-05-13` beta header adds to `thinking_delta` events are approximate. Their job is to let an app show how much Claude has thought so far while the response is in progress. Their sum shouldn't be treated as the billed count.